`old_path` and `new_path` are the two location fields of `rename`, a command in the Claude API memory tool. They give the current and the desired location of a file or directory, so one command handles both renaming and moving.

```json
{
  "command": "rename",
  "old_path": "/memories/draft.txt",
  "new_path": "/memories/final.txt"
}
```

Your application runs the operation, and the recommended success text is `Successfully renamed {old_path} to {new_path}`. Reject any request whose `old_path` is the memory root `/memories`, because the tool description tells Claude that this directory cannot be renamed.